**Scheduled tasks in Claude Cowork: RFC inbox to draft**

A scheduled task in Claude Cowork runs a job on a schedule. There are two ways to create one: ask Claude to set it up, or open Scheduled in the sidebar. The prompt below creates a task that turns new one-pagers into structured first drafts of RFCs (design proposals), using `/system-design`, a skill from the Engineering plugin.

```
Set up a scheduled task for weekdays at 9am: check RFCs/inbox for new one-pagers, run /system-design on each one, and write the structured draft to a numbered folder under RFCs/.
```